Claude has finished mapping a firm's aging risk-reporting application, and the architect responsible, Elena, now has to choose what to do with it and prove the result is safe. Anthropic's guide "The AI investment firm" lays out three paths once a legacy system has been mapped. The firm can upgrade it in place, port it module by module, or rebuild it on a modern architecture. The check is the same whichever she picks: the firm runs the old and new versions side by side to confirm that the outputs match. Elena can therefore decide among the three on their merits, and plan from the start for a period when both versions of the risk application run in parallel and their results are compared.